**Q: I've shipped chat products before, but never for children. For a kids' app on Anthropic's API, what does Anthropic suggest for keeping bad content out and catching problems?**

Two of the example measures in Anthropic's guidelines for organizations serving minors address these needs, and they do different jobs. Content moderation and filtering is suggested for blocking inappropriate or harmful content. Monitoring and reporting mechanisms are suggested for identifying potential issues and addressing them. Both belong among the additional safety features that your organization implements for its own use case. They are examples from a list that is not exhaustive, which also includes age verification systems and educational resources for minors.